A script that removes a member or replaces the IP allowlist through the Claude Admin API fails under default settings if it authenticates with an API key, whichever type of key it uses. In a Claude Console organization, such requests alter access, reduce protection, or relocate data, and they are meant to carry an access token scoped to `org:admin`. The Admin API calls this group of requests sensitive actions.